During the holiday rush, an online shop borrows several whole groups of staff to cover its orders line. In January, Olu, who maintains the shop's integrations, must release one group early and the rest a week later.

The Zoom Contact Center API lets him work with teams on a queue. POST on the queue's teams path assigns teams, and there are two ways to take them off again:

```
POST   /contact_center/queues/{queueId}/teams           assignQueueTeams
DELETE /contact_center/queues/{queueId}/teams           batchDeleteQueueTeams
DELETE /contact_center/queues/{queueId}/teams/{teamId}  deleteQueueTeam
```

For the early release Olu calls `deleteQueueTeam`, which unassigns a single team identified by `{teamId}`. A week later he calls `batchDeleteQueueTeams`, a DELETE on the same path used for assignment, which unassigns multiple teams. The Zoom plugin in anthropics/knowledge-work-plugins lists all three under the Queues tag of its Contact Center reference.